A helper function in a wedding-seating planner collapses two different responses into the single log line "no cache problem". Both come from Claude API cache diagnostics, the opt-in, server-side comparison of consecutive requests that explains prompt-cache misses on platforms that have it. The two nulls need separate handling.

```json
"diagnostics": null
```

This says nothing diverged before the last breakpoint (the last `cache_control` marker). It does not say that the cache hit. Read `cache_read_input_tokens` in `usage` to learn whether tokens were served from cache.

```json
"diagnostics": {"cache_miss_reason": null}
```

Here the comparison wasn't ready, so the response carries no verdict either way. Check the next turn's result. The planner's log should record the first as "no divergence found" and the second as "comparison pending".